A high school history teacher asks Claude to "make a deck on the causes of the First World War." He expects a PowerPoint file, but the slides appear as something he edits inside Claude. Nothing has gone wrong.

When a request for a deck or a document doesn't name a file format, Claude may build it as an artifact instead of a file. An artifact is edited in Claude and exported when it is done, so the teacher can keep refining the slides there and export them at the end.

To get a file from Claude's file creation feature instead, he states the format in the request: "Make a PowerPoint deck on the causes of the First World War." The same applies to documents, where he could ask for a Word document by name.